**Decision guide: where to turn when Agent Battle misbehaves**

Agent Battle is Anthropic's Minecraft workshop on Claude Managed Agents, found under `agent-battle/` in the `anthropics/cwc-workshops` repository. The right response to a problem depends on what went wrong.

**Setup hasn't been done yet.** Type `/cwc-setup` at the Claude Code prompt. It ends with `▸ ready`. This command and `/cwc-fix` are both defined in `.claude/commands/`.

**Something broke and Claude Code is open.** Use `/cwc-fix`. The workshop also ships `CLAUDE.md`, a troubleshooting playbook that Claude Code reads. The blunt alternative is this:

```bash
./setup.sh --restart && rm -f .agent_cache.json
```

**The viewer is blank blue underground.** The cause is prismarine-viewer issue #250, in which y<0 isn't rendered. `npm install` runs a postinstall patch. With an old `node_modules`, run the command below and then hard-refresh (Cmd-Shift-R):

```bash
(cd bot && node patch-viewer.cjs) && ./setup.sh --restart
```

The patch runs inside `bot/`, the directory that holds the mineflayer bot, the Minecraft server and the relay client.

**The message is "bot is not connected to the relay".** The bot lost its connection to the event server and reconnects automatically within seconds. If the message persists, run `./setup.sh --restart`.

**Everything runs, but the agent's choices look wrong.** Test the configuration with `python3 my_agent.py --eval`, which scores it on single-turn decision probes in about 30 to 60 seconds. The `harness/` directory contains those `--eval` probes as well as logging, `verify.py` and a Messages-API reference.